**Does a finished run leave data behind?**

Yes. After an agent completes its work in Claude Managed Agents (beta), the transcript is still there, because sessions hold state and deletion is up to you. The matching eligibility rule concerns zero data retention, abbreviated ZDR: Managed Agents does not qualify for it. One case is excepted, namely Managed Agents that are self-hosted and covered by Legacy ZDR.